**`cacheScope: "public"` versus `cacheScope: "private"`**

The `cacheScope` values in the Model Context Protocol (MCP) proposal SEP-2549 (created 2026-04-09, Final) set different rules for caches:

- `"public"`: any client or intermediary, such as a shared gateway or proxy, MAY cache the response and serve it to any user.
- `"private"`: only the requesting user's client MAY cache the response. Shared caches, such as multi-tenant gateways, MUST NOT serve a cached copy to a different user.

Later revisions, if any, appear in the current MCP specification and its changelog.